`tool_result` is for client tools, the ones your code runs. When a Claude Messages API `tool_use` response also holds a waiting server tool call such as web search, that call gets no `tool_result`. The follow-up user message contains one block per client `tool_use` block and nothing else:

```json
{
  "role": "user",
  "content": [
    {"type": "tool_result",
     "tool_use_id": "toolu_01PjgRJLbXrXEMZwDNYLnBqk",
     "content": "Linux demo-host 6.8.0-52-generic x86_64 GNU/Linux"}
  ]
}
```

The API adds your results to Claude's unfinished turn and runs the server tool itself.